# Decision Guide: Handling an Imperfect Trade Study Matrix

A trade study matrix lists criteria, their weights, the design options and each option's scores. The `trade-study-report` skill in the Claude for Manufacturing plugin sets a response for each common defect in that matrix.

**Do the weights fail to sum to 100?** Report the discrepancy. The skill does not normalize the weights silently.

**Is an option missing a score on some criterion?** Report the gap. A score is never imputed, meaning no guess or filler value goes into the empty cell.

**Are the scores on different scales?** One criterion may run 1–5, another 1–10, and a third may be in raw units. Here normalization is the right move, and the normalization is shown. Scores and weights are therefore treated differently: mismatched score scales are converted in the open, while a wrong weight sum is reported.

**Do criteria point in different directions?** Cost and mass are lower-is-better, and others are higher-is-better. Make the direction explicit for each criterion and verify it before computing weighted totals. One backward criterion silently inverts the result, and the arithmetic gives no sign of the error.

**Is there only a matrix, with no analysis results yet?** Produce the scored comparison anyway, and mark it clearly as judgment-based rather than analysis-based.

**Did two options finish within noise of each other?** State that explicitly. The skill does not present a false winner.